**Q: When an MCP extension is archived, is it wiped? Does the whole repo go with it?**

Nothing is wiped. SEP-3392, the Model Context Protocol's Extension Lifecycle process (created 2026-09-25), says an archived extension keeps its name, its identifier and its history, and gains a notice at the top explaining why it was archived. The `specification/archived/` directory holds extensions that ended as well as those promoted to Core, so that notice tells you which case you are looking at.

The repository's fate depends on its type. An `ext-<area>` repository can group several extensions, and the Core Maintainers archive it when every extension in it is archived. An `experimental-ext-<name>` repository, where everything is Experimental, is archived by the Core Maintainers as a whole.